`ANTHROPIC_API_KEY`, `ANTHROPIC_AUTH_TOKEN` and an `ant auth login` profile are the credential sources that `Anthropic::Client.new` resolves by itself in the Anthropic Ruby SDK. Relying on them is preferred for local development, and hardcoding a key is discouraged. The `api_key:` argument is only for injecting one specific key. A key that isn't scoped to one workspace must also name a workspace, through `workspace_id: "wrkspc_..."` on each `create` call.

```ruby
client = Anthropic::Client.new                           # from the environment
client = Anthropic::Client.new(api_key: "your-api-key")  # specific key
```